When a developer builds an integration, such as a spend dashboard, on Claude Platform's Usage and Cost Analytics API (beta), the requests should say which application is calling. That information helps Anthropic understand how the API is being used. The developer swaps in the app's own name, version and address for the placeholders below and sends the result as the User-Agent header:

```text
User-Agent: YourApp/1.0.0 (https://yourapp.com)
```